An `*anthropic.Skill` value, paired with an `error`, is what the Anthropic Go SDK (anthropic-sdk-go) returns both when a skill is created and when one is looked up. Creation goes through POST /v1/skills, which is the job of `client.Skills.New`. A lookup by ID goes through GET /v1/skills/{skill_id}, which is the job of `client.Skills.Get`.

```go
// params is an anthropic.SkillNewParams
created, err := client.Skills.New(ctx, params)

// skillID is a string; query is an anthropic.SkillGetParams
skill, err := client.Skills.Get(ctx, skillID, query)
```